Lawyers working in Microsoft Word or Google Drive can keep their company's context, playbooks, and earlier work product with them through a Word plug-in and Drive connectivity that share one intelligence layer with a web interface. Before any advice or document is finalized, the lawyer still reviews the output, examines the reasoning, and confirms the legal sources. The product that works this way is GC AI, built on Claude.